Computer vision accuracy is a limitation of Claude's computer use tool: when generating desktop actions such as clicks, Claude might make mistakes or hallucinate the specific coordinates it outputs. Summarized thinking, a summary of the model's reasoning, can help you understand what happened and identify potential issues. The models that support the `computer_toolset_20260801` toolset, such as Claude Opus 5.5 and Claude Sonnet 5, omit thinking text by default. To receive it, set `display: "summarized"` on the thinking configuration.